A developer has been handed a credential and one assignment: report what each organization in the Claude for Government tenant spent in October 2026. He doesn't know which address to call.

The credential is a tenant usage key (beta), which reads usage and estimated cost across organizations. Its requests go to the same paths, with the same headers, as other Analytics API requests. This one returns each organization's estimated cost for October:

```http
GET https://<claude-for-government-host>/gateway-api/v1/organizations/analytics/cost?starting_at=2026-10-01T00:00:00Z&ending_at=2026-11-01T00:00:00Z&group_by[]=organization_id
x-api-key: <your-tenant-usage-key>
anthropic-beta: analytics-usage-cost-2026-08-24
```

Both timestamps are midnight UTC, as these keys require, and `group_by[]=organization_id` splits the rows by organization. To fill in the host, he or the tenant administrator opens **Settings > Admin API keys** in the tenant admin portal, which shows the full address and a sample curl command.